The `setup` binary is the setup component for MCP tunnels on Claude Platform, a feature in research preview. It ships inside the `mcp-proxy` image. A Docker Compose deployment invokes it directly with a subcommand such as `init` or `renew-cert`. A Helm deployment relies on the chart's hooks and CronJobs to run it.

```bash
docker compose run --rm setup <subcommand>
```